**Zoom OAuth refresh request: what endpoint, body and headers?**

Send a POST to `https://zoom.us/oauth/token`. The body is form-encoded with `grant_type=refresh_token` and `refresh_token` set to the user's current refresh token, the credential that obtains new access tokens without re-authorization. Two headers go with it: `Authorization` with Basic auth built from the base64 of `CLIENT_ID:CLIENT_SECRET`, and `Content-Type: application/x-www-form-urlencoded`. The Zoom plugin's token-lifecycle guide (anthropics/knowledge-work-plugins) writes it this way:

```javascript
const response = await axios.post(
  'https://zoom.us/oauth/token',
  qs.stringify({
    grant_type: 'refresh_token',
    refresh_token: refresh_token
  }),
  {
    headers: {
      'Authorization': `Basic ${Buffer.from(
        `${CLIENT_ID}:${CLIENT_SECRET}`
      ).toString('base64')}`,
      'Content-Type': 'application/x-www-form-urlencoded'
    }
  }
);
```